Securing a team's own service or package with a model begins with setup: a threat model bootstrapped from code and docs plus an interview, and real investment in a sandbox of the environment. Scanning follows, then verification of findings by an independent agent. Triage uses the team's criteria, with every finding rated high or above getting a review. After patching, the scan is repeated periodically. This sequence is how "Using LLMs to secure source code," from Anthropic, applies its find-and-fix loop beyond the demo target.